In Claude for Manufacturing's `supplier-escape-to-alternate-source` skill, the supplier-caused flag records the claim that a named vendor caused a defect. A flag that arrives unapproved blocks the chain, and Claude reports it as needing an owner. A second case arises when evidence points at the supplier but the leading root-cause candidate is something else. The flag carries the fields `is_leading_candidate` and `competing_candidates` for exactly this, and the sourcing then proceeds as an exploratory search that is labelled as one.